An application that switches off parallel tool use on its Claude API requests needs a second look when it adopts programmatic tool calling. In that feature, Claude writes a script that invokes your tools, using the code execution tool at `code_execution_20260120` or newer. Switching parallel tool use off is unsupported alongside it. The incompatible setting is written `disable_parallel_tool_use: true`.